**Surely linking our AWS account in the Verification Portal is reversible, like most integrations? I was going to use my sandbox org for now.**

Hold off on the sandbox. When you apply to become an Enterprise Frontier Safeguards (EFS) platform on Amazon Bedrock, the link between your AWS account and an Anthropic organization is one you can't undo yourself once it's made in the Verification Portal.

Sign in with the Anthropic organization that will hold your user profiles, the records that identify each of your end customers to Anthropic. From there the portal has you link the AWS account, apply to be a platform, and accept the EFS terms for customer use. Anthropic then reviews the application.